Machine-readable marking, meaning text watermarks plus Content Credentials (C2PA) on files where supported, is available at launch on Claude models launched on or after August 2, 2026. Earlier models follow a different path. The EU AI Act includes a transition period for AI systems launched before August 2, 2026, and Anthropic is adding watermarks to the outputs of Claude models that were released before that date.